Auto is the default mode of Claude's Tool access setting, which controls how connectors (services connected to Claude) load into a conversation. In Auto, Claude decides dynamically which connectors to load based on what the user is working on. It is the best starting point for most users, and it is available to everyone on Claude, Cowork, Claude Desktop, and Claude Mobile (iOS and Android).